Every night, a bike-share operator has an agent draft plans for moving bicycles between docking stations. The agent runs on Claude Managed Agents. Most nights are simple, so the developer goes looking for a switch that stops the agent from reasoning before it answers.

No such switch exists there. Thinking, the step in which Claude works through a problem before replying, is always on in Managed Agents. Managed Agents sets the thinking configuration itself, and an agent definition has no `thinking` field to edit.

The control that does exist is effort, which changes how readily and how deeply Claude thinks. The developer sets effort on the agent's model. A lower setting suits the routine nights that cost too much or take too long. If the rebalancing plans come back shallow, the developer raises effort on the model instead.